A key that has no organization of its own cannot list Plugin shares in the Claude Plugins API without saying which organization to read, so it has to name one on every request. An Admin API key holding just `read:plugins` faces a different rule: it gets a 404 for any organization but its own. The same goes for every key except a `read:org_audit` or `read:compliance_org_data` key created for all of a parent's linked organizations. Both rules concern the `organization_id` query parameter of List Plugin Shares (`GET /v1/organizations/plugins/{plugin_id}/shares`), a Claude Enterprise endpoint.